**Summing `estimated_overage_spend` and `attributed_list_price`**

`estimated_overage_spend` and `attributed_list_price` are addable across days, so date-range rollup mode (`starting_date`/`ending_date`) in the Claude API's Get Skill Usage endpoint returns the window's sum. With `group_by[]=user_id`, each row's `estimated_overage_spend` is that user's own attributed spend.

```
GET /v1/organizations/analytics/skills?starting_date=2026-07-01&ending_date=2026-08-01&group_by[]=user_id
```

On `group_by[]` and `filter[]` requests, both amounts can total below the ungrouped value for the same skill and dates. Those cuts exclude spend attributed to a member–skill pair with no counted usage on that day. The endpoint requires a Claude Enterprise plan and the `read:analytics` scope.